**What comes bundled in the House Blueprints for Minecraft plugin?**

Two components ship with it, according to the plugin's entry in the Claude marketplace. The first is called Pagespool for Litemapy, and it connects to api.pagespool.com. The second is house-blueprints, which is meant for moments when someone wants to build something in Minecraft and needs a design, a plan, a block list or a schematic for it. Both belong to a plugin that turns a request to Claude, such as a castle or a cottage, into a plan to build from.